Getting Claude Opus 4.5 or Claude Haiku 4.5 to reason about a tool result before its next call takes more setup than on models with adaptive thinking, where the Messages API has this behavior on by default. A Messages API request to either model has to use the deprecated extended thinking and also carry a beta header. The feature is interleaved thinking, and the header value to send is `interleaved-thinking-2025-05-14`.